Omar runs the build machines for a small robotics company. When a colleague suggests an AI assistant for pull requests, his first question is practical: where does this thing run, and what does it call out to?

The answer for Claude Code Action has two halves. The action executes entirely on the user's own GitHub runner, the machine that runs the repository's workflow jobs. The Anthropic API calls, however, go to the provider that the user has chosen. The supported choices are the Anthropic direct API, Amazon Bedrock, Google Vertex AI and Microsoft Foundry. Omar can record it that way in his infrastructure notes: execution on the company's own runner, and API calls sent to whichever provider the team picks.